Batch API savings (50% off every token, results within 24 hours) stack with most other ways to optimize cost on Claude Platform. Prompt caching is one example, since cached tokens receive the discount too. Three things are excluded: batching does not combine with fast mode, with message threads, or with Claude Managed Agents sessions. Check a job for those three before planning to batch it.